The `anthropic-workspace-id` header is specific to Claude Platform on AWS among the AWS routes to Claude. It is mandatory there for two groups of calls, inference requests and resource requests. On Amazon Bedrock it is not applicable, whether the integration is `bedrock-mantle` (the Messages API) or `bedrock-runtime` (Converse and InvokeModel), so it is an addition to plan for during a migration.